**Recipe: reusing the request half of Anthropic's inventory agent (Python SDK)**

Use this recipe to start a Claude API agent that reasons between tool calls. It covers the request, which is one of three ingredients. You still need a loop that runs each call and returns its result, plus a history that keeps assistant responses intact with their thinking blocks.

1. Create the client with `anthropic.Anthropic()`.
2. Annotate the tool definition as `ToolParam`, the history as `list[MessageParam]` and the return value as `Message`. The loop's results will later use `list[ToolResultBlockParam]`.
3. Send `thinking` and `tools` in the same request.
4. Pass the `system` prompt every time, since it is what asks Claude to reflect before acting.

```python
client = anthropic.Anthropic()

get_record: ToolParam = {
    "name": "get_record",
    "description": "Get a product or supplier record by ID.",
    "input_schema": {
        "type": "object",
        "properties": {"id": {"type": "string"}},
        "required": ["id"],
    },
}

SYSTEM = (
    "After each tool result, reflect on what it shows and "
    "plan your next step before you act."
)

messages: list[MessageParam] = []


def send() -> Message:
    return client.messages.create(
        model="claude-opus-5-6",
        max_tokens=16000,
        thinking={"type": "adaptive", "display": "summarized"},
        system=SYSTEM,
        tools=[get_record],
        messages=messages,
    )
```

The two keys inside `thinking` do separate jobs. Adaptive thinking is chosen by `"type": "adaptive"`. Printable text in the thinking blocks, available as `block.thinking`, comes from `"display": "summarized"`.

The model and limit above, `claude-opus-5-6` and `max_tokens=16000`, are the values in Anthropic's tutorial on thinking across tool calls. A project on the 4.x generation can check its model against the six that the tutorial supports: claude-haiku-4-5-20251001, claude-sonnet-4-6, claude-opus-4-5-20251101, claude-opus-4-6, claude-opus-4-7 and claude-opus-4-8.